Mobile app restriction, available on Claude Team and Enterprise plans, is a policy control for official Claude apps and mobile browsers. It isn't designed to stop a modified app, a custom client, or a browser that hides what it is. For stronger controls, use it together with SSO, IP allowlisting (in public beta on Enterprise plans), and device management.